`resources`, `vault_ids`, `metadata` and `description` are optional arguments of `anthropic_beta_deployment` in the Anthropic Terraform provider. `resources` lists items such as repositories or files to mount into each session's container, up to 500. `vault_ids` lists up to 50 vaults of stored credentials the agent can use during sessions created from the deployment. `metadata` is a map of arbitrary strings with at most 16 pairs, keys up to 64 characters and values up to 512 characters. `description` says what the deployment does.